"Do we know who built this?" asks an IT administrator at a language school, after a colleague requests an add-on for analyzing website behavior in Claude. The add-on is the Microsoft Clarity Skills - Automations.app plugin, and its page in the Claude marketplace carries two fields that answer her.

The "Made by" field names Automations.app. The "Developer tier" field reads Verified, and the listing explains the term: "Verified plugins come from developers whose identity Anthropic has verified." The administrator can therefore record that Anthropic has verified the identity of the developer behind this plugin. The definition is a statement about the developer's identity, so that is the claim she passes on to her colleague. A "Learn more" link sits beside the tier on the listing.